Late on a Friday, Andre has finished registering an app in Microsoft Entra, granted consent and deployed the configuration to his own machine at a media agency. Connecting Claude to Microsoft 365 still fails, with this message:

```text
Client application is not authorized for this resource
```

He is tempted to recreate the registration. During setup of the remote Microsoft 365 connector for Claude Desktop on 3P, though, this error has a cause on Anthropic's side: the Anthropic allowlist has not yet been updated. The fix is to wait for confirmation that the update has happened and then connect again.

Mistakes in Andre's own setup show up as other errors. `AADSTS50011` signals a redirect URI mismatch, `AADSTS50194` means the Tenant ID is missing from the configuration, and `AADSTS65001` means admin consent still has to be completed.